**Tool dispatcher in a hand-written Claude agent**

A tool dispatcher is one function in your program through which every Claude API tool call passes. It receives the `name` and `input` of a `tool_use` block, Claude's request to run a tool. The name selects a branch, the input supplies the arguments, and a name matching no branch produces an error dictionary. This Python version, `run_tool`, hardcodes its result in place of a real calendar API call.

```python
def run_tool(name, tool_input):
    if name == "create_calendar_event":
        return {
            "event_id": "evt_123",
            "status": "created",
            "title": tool_input["title"],
        }
    return {"error": f"Unknown tool: {name}"}
```